# Troubleshooting: an orchestrator alert fired in a Claude Code self-hosted environment

This entry covers the sample Prometheus alerts for the orchestrator, the optional autoscaling process that starts runners as Claude Code cloud sessions queue. Self-hosted environments are in public beta on Team and Enterprise plans.

**`ClaudeOrchestratorDisconnected` (critical, `for: 2m`).** The orchestrator cannot reach the Anthropic control plane. The underlying metric drops to `0` after any failed poll.

```
claude_code_self_hosted_orchestrator_connected == 0
```

**`ClaudeOrchestratorPollErrors` (warning, `for: 2m`).** PollSpawnHints calls are failing on the named pod. The counter carries an `error_kind` label (`transport`, `timeout`, `5xx`, `429`, or `4xx`) that shows which kind of failure occurred.

```
sum by (pod) (rate(claude_code_self_hosted_orchestrator_poll_errors_total[5m])) > 0
```

**`ClaudeOrchestratorPollStale` (warning, `for: 2m`).** More than 90 seconds have passed without a poll. The limit is higher than the runner's 60 seconds because this poll loop waits on hook execution.

```
claude_code_self_hosted_orchestrator_last_poll_age_seconds > 90
```

**`ClaudeOrchestratorSpawnHookFailing` (warning, `for: 5m`).** The pod recorded more than three `spawn-runner` hook failures in five minutes, counting every result other than `ok`.

```
sum by (pod) (increase(claude_code_self_hosted_orchestrator_spawn_hooks_total{result!="ok"}[5m])) > 3
```

**`ClaudeOrchestratorCircuitBroken` (critical, `for: 1m`).** Sessions are blocked from spawning. Open the environment's **Activity** tab, read each session's error, fix the cause, and then select **Retry**. The count can stay above zero after the fix, because a session remains blocked until an Owner retries it or a user sends it a new message.

```
max by (namespace) (claude_code_self_hosted_orchestrator_queue_circuit_broken_sessions and on (instance) max_over_time(claude_code_self_hosted_orchestrator_connected[2m]) == 1) > 0
```